`axt-verify run`, the scheduled command of Anthropic's verifier for the beta Access Transparency transparency log, re-reads only its 7-day window of events and does not re-check your whole history. For that reason you keep the events you export. To detect an older event that was removed from or rewritten on the Activity Feed, re-export that range from the feed and compare it with the copies you kept. The re-export can also be verified with `axt-verify events FILE`, which proves that the events in a file are committed in the log.